**Taking apart a connector URL**

An Owner in Claude Enterprise who connects a private Model Context Protocol (MCP) server through an MCP tunnel enters a URL like this one:

```
https://docs.abc123.tunnel.anthropic.com/mcp
```

Each piece has a different origin.

`abc123.tunnel.anthropic.com` is the tunnel domain. Every tunnel has one, and the tunnel behind it serves only the organization that created it. That restriction is not caller authentication: the tunnel does not authenticate callers, so the MCP server should still require OAuth.

`docs` is a route name, and you choose it. A route pairs a name with the internal HTTP or HTTPS URL of one MCP server, and the name becomes a subdomain of the tunnel domain. A second server would get a second route. If that route were named `tickets` and the server also used the path `/mcp`, its connector URL would be `https://tickets.abc123.tunnel.anthropic.com/mcp`.

`/mcp` is the MCP server's own path.

The hostname matters because it is what `mcp-proxy`, the proxy container in your network, uses to pick a destination. The proxy decrypts Claude's request, finds the route that matches the hostname, and forwards the request to that server. It then returns the response, encrypted, by way of `tunnel-client`, the container that holds the outbound connection to Anthropic.

`https://` at the front can mislead. TLS protects the request from Anthropic as far as the proxy and no further. What happens on the last hop depends on the route's target: when the route points to an `http://` URL, traffic between the proxy and the MCP server is unencrypted even though the connector URL starts with `https://`.